Anthropic can locate the IAM roles of an Enterprise Frontier Safeguards (EFS) storage stack only when their names carry the right digest. That digest is the first 20 lower-case hex characters of a SHA-256 hash over the organization ID, the user profile ID and the bucket name. For a bucket without a user profile ID, on a Mac that has no `sha256sum`, the command is:

```
printf %s 'anthropic-efs:<OrganizationId>/<BucketName>' | shasum -a 256 | cut -c1-20
```

When there is a user profile ID, the hashed string is `anthropic-efs:<OrganizationId>:<UserProfileId>/<BucketName>`. The output is passed to the CloudFormation template as `RoleDigest`.